Software that needs the meeting intelligence of MeetGeek.ai, an AI-powered meeting assistant, can reach it programmatically through a structured API interface. That interface comes from a server whose foundation is the official MeetGeek API, as its entry in the Claude marketplace states. The component providing this access is called the MeetGeek MCP Server.